To see in your own telemetry backend when Claude Code clears out old session transcripts and other application data, look for the OpenTelemetry event whose `event.name` is `"retention_sweep"`. Anything older than the `cleanupPeriodDays` setting is what the cleanup sweep deletes, and every run of that sweep produces one record. The full event name is `claude_code.retention_sweep`, available from Claude Code v2.1.227 onward. Its only destination is the backend you set up, which holds for every Claude Code OTel event.